**How can a long-running agent be given a dollar limit?**

Suppose an agent will work unattended overnight and its owner wants new model requests to stop once a chosen dollar amount has been consumed. Claude Managed Agents can enforce this on the platform side: it tallies the session's consumption at public list rates as the work proceeds and compares that tally, the list cost, with a ceiling chosen at creation time. The ceiling is hard, and setting one is optional. This feature is the session budget, part of the Managed Agents beta that uses the header `managed-agents-2026-04-01`.